**Including a PNG inline in a Claude message**

To carry a PNG inside the request itself, a Claude API call needs three pieces of information: that the picture is inline, what format it has, and the encoded content. These map to `"type": "base64"`, `"media_type": "image/png"` and `"data"`, all placed in a `source` object. Wrapping that object in `{"type": "image", ...}` produces a base64 image block. This Python SDK call sends one to Claude Opus 5.6, with `image_data` already holding the base64 string:

```python
image_block = {
    "type": "image",
    "source": {"type": "base64", "media_type": "image/png", "data": image_data},
}

response = client.messages.create(
    model="claude-opus-5-6",
    max_tokens=16000,
    messages=[{
        "role": "user",
        "content": [image_block, {"type": "text", "text": "What's in this image?"}],
    }],
)
```